# Storage plan: what lives in the session and what lives on the account

Adding Sign in with Claude (in beta, so endpoints, parameters and behavior may change) gives a back end two places to keep data. Mixing up how each one is read or written can put a person in the wrong account.

## Browser session: values for one attempt

When the user clicks the button, the back end generates `state`, `nonce` and a PKCE code verifier, and stores them with that browser's session.

- **Reading `state`.** On the callback from `auth.claude.com`, fetch the expected value from the session of the browser that made the request. A table keyed by the callback's `state` parameter is the wrong design, because a forwarded link would find a match and could sign your user in as someone else.
- **Reading `nonce`.** The ID token, the signed JWT that describes the user, contains a `nonce` claim. Application code compares it with the session's copy, and a difference means rejection. Don't count on the JWT library for this test.

## Account record: the lasting link

The account holds the ID token's `sub` claim, and sign-ins are looked up by it. The email address is not the key. When a `sub` is found, the app just opens its own session for that account.

A person keeps one `sub` across every sign-in to a given OAuth app. Any other app sees another value for that person, which includes your own test and production apps, so a `sub` saved in one won't match in the other.

## When the link is written

On a first sign-in, the app settles on a new account or a properly matched existing one, saves `sub` there, and then starts its session. A browser that happens to be logged in to an account isn't sufficient grounds for saving `sub` on it.